One fabricated quote is treated as reason enough to check an entire column instead of a sample. When a quote turns out to be composed, paraphrased or reconstructed, or is not found at the span it cites, three things follow. The cell drops to `needs_review` with `quote_mismatch` in its notes, the column as a whole is flagged, and the spot-check extends to the column's remaining rows. These are Claude's instructions in the normalization step of `/tabular-review`, a skill in the corporate-legal plugin (anthropics/claude-for-legal).